**Four customer statements on Claude and Vertex AI, compared**

Anthropic's Claude on Google Cloud page quotes four people whose companies run Claude models on Google Cloud's Vertex AI. Each statement is the speaker's own claim, and none names a model version.

| Speaker | Title | What Claude on Vertex AI does for the company |
|---|---|---|
| Andrew McNamara | Director of Applied AI | Helps it empower millions of merchants through Sidekick, its AI-enabled commerce assistant |
| Amjad Masad | Founder and CEO | Makes its AI agent more powerful and lets it easily connect with other Google Cloud services, such as Cloud Run |
| Gunjan Patel | Director of Engineering, Office of the CPO | Brought a 20% to 30% increase in code development velocity |
| Justin Watts | Distinguished Engineer | Provides a model that excels at tool calling, on a platform integrated with core workloads like GKE and Cloud Run |

The four stress different things. McNamara reports what users say: many merchants told his company that Sidekick "feels like a lifeline for small businesses." Patel supplies the only percentage, and adds that the arrangement enables his company to "hardwire security into code before it ships."

Masad and Watts both emphasize integration, and both mention Cloud Run. For Masad, the connected services work behind the scenes to help customers turn their ideas into apps. Watts calls getting Claude on Vertex AI "a win-win that makes life so much easier."